**Keeping the Mac free while Claude works in apps**

Being able to go on using a Mac while Claude operates apps was the aim of a change in Claude Code 2.1.340. It applies only on macOS 15 or later, and it can be reversed through "How Claude uses the apps you allow", a setting found in `/config`. The feature that moved to the background is computer use.